The competitive mapping exercise in Anthropic's "The Founder's Playbook: Building an AI-Native Startup" has two steps. First, the founder asks Claude to map the competitive landscape by tier: direct competitors, indirect competitors, potential acquirers, and adjacent players who could move into the space. Second, the founder asks Claude to argue why each of the four tiers poses a genuine threat to success, "not just the version of the threat that's easiest to dismiss."